250 per user, per resource app, per month is the ceiling on Identity Assertion JWT Authorization Grants (ID-JAGs) issued under Okta SSO for Identity Engine orgs, where issuing is included. MCP clients exchange these grants for access tokens in Enterprise-Managed Authorization. Going beyond the ceiling takes Okta for AI Agents. The Okta feature behind this, marked Available for the issuing role and the accepting role, is Cross App Access, abbreviated XAA.